**Invalid structured output schemas in the Claude Agent SDK**

An invalid schema, meaning a value for the `schema` key of `outputFormat` (TypeScript) or `output_format` (Python) that isn't valid JSON Schema, makes a Claude Agent SDK run fail at startup. The error names the problem, which points to what needs correcting. This behavior applies from v2.1.205 on. Before v2.1.205, such a schema was silently ignored, and the agent returned unstructured text in place of the structured output that was requested.